**Briefing: what three customers reported about Claude Sonnet 5.5**

Claude Sonnet 5.5 is listed on Anthropic's Claude Platform page (claude.com/platform/api) as a "High-performance model for coding and agents." Three customer testimonials on that page describe their own tests of it. Every result below is the customer's claim.

**Epic, on gameplay code.** Epic described its trial as early testing. It said Sonnet 5.5 "cleared the same quality bar you'd expect from a higher-tier model," and that the model held up on both a system design audit and a data-flow review. Epic added that the model managed tens of thousands of lines of code for gameplay system architecture, kept its responses fast, handled tasks lasting multiple hours, and delivered with less prescriptive prompting.

**Slackbot, on offline evals.** Evals are evaluation tests that score a model's work. The customer quoted about Slackbot left all of its prompts unchanged and ran Sonnet 5.5 against Sonnet 5. The newer model did better on almost all of the offline Slackbot evals, took fewer steps, and used about 14% fewer output tokens, the units of text that a model generates. In that customer's view, quality and speed matter most when someone gives Slackbot a task.

**A support operation, on tickets.** A third customer fed Sonnet 5.5 hundreds of real support use cases covering replies and escalation requests. It reported fewer wrong decisions and faster ticket resolution than with the Claude models it was using in production. Its headline figure was that tickets were processed 20% faster.